Microsoft Entra ID authentication is one of two ways to authenticate to Claude in Microsoft Foundry, the other being API keys. It lets you manage access with Azure role-based access control (RBAC) and integrate with your organization's identity management. Setup has three steps: turn on Entra ID authentication for the Foundry resource, get an access token from Entra ID, and place that token in this request header:

```text
Authorization: Bearer {TOKEN}
```